Three hosts, `github.com gitlab.com bitbucket.org`, make up the default list from which external Claude plugins may be cloned during marketplace validation; this allowlist guards against SSRF (server-side request forgery). Each plugin gets 120 seconds by default for its clone and validation. An internal npm mirror can optionally be specified too. These settings are the inputs `allowed-hosts`, `external-timeout-secs` and `npm-registry` of the `validate-plugins` action in the GitHub repository anthropics/claude-plugins-community.